A language-tutoring app is trying out a different Claude model for its conversation partner. The developer changes only the model name in the request, and reply lengths and timings shift. He can't tell how much of the shift belongs to the new model, because his code has never said how hard the model should work.

The missing piece is effort, the Claude API setting for how many tokens a model spends on thinking, text and tool calls. Default effort levels differ between Claude models. A request that leaves effort unset gets the default of whichever model it names, so a model swap can change the effort level at the same time.

He should set effort explicitly in his requests, picking a level the model accepts with the `thinking` setting the code sends. The level is then a known quantity in each comparison, chosen by testing on his eval of tutoring conversations.